A security analyst at a university keeps a dashboard with one row per security check for her Claude organization. One check she expected is absent from the latest data, and she wonders whether to color that row green.

She should not. Her data comes from the Claude Compliance API endpoint `GET /v1/compliance/organizations/{organization_id}/security_posture`, which returns a `SecurityPostureRetrieveResponse`. Its `controls` field is an array of objects holding the organization's controls, and that array is never empty. An individual control, however, can have no entry in it. This happens, for example, when the control is about a feature that the organization cannot have. For that reason a missing control is not a pass.

Her dashboard should take a result only from an entry that is actually present in `controls`, and should show an absent control as having no entry.